**Claude Tag's Allowed websites box won't take `*`. And does `*.example.com` include the bare domain?**

**Allowed websites** in a Claude Tag connect form lists the hosts a credential may be sent to, and a credential is always limited to specific hosts, so `*` on its own is refused. A wildcard works only as the leftmost label. `*.example.com` matches subdomains at any depth, such as `api.example.com` or `eu.api.example.com`, but not `example.com` itself, which needs its own entry. If what you want is for Claude to reach any host without a credential through Agent Proxy, that is a separate option called Allow all hosts, not something set in this field.